`async_tools: {type: "disabled"}` is the setting to apply to a Claude Managed Agents (beta) scheduled deployment whose cron-fired runs keep failing because they can't have async tools. With `{type: "enabled"}`, each run's session is given async tools, which change how a client answers calls. A run for which that is not possible fails with `session_creation_rejected_error`, and this failure does not pause the deployment. The field to send in the deployment update:

```json
{"async_tools": {"type": "disabled"}}
```